An elevator maintenance firm's fault-diagnosis plugin has uploaded cleanly a dozen times. Today's build fails with `400`. The only difference is that a test run left its debug output, millions of nearly identical lines, in the folder that gets packaged.

The Plugins API for Claude Enterprise is applying its content scan's rule on repetitive files. The scan refuses a version whose files together unpack to more than 50 times the size of the archive that Anthropic stores for it. Anthropic can change this limit. While content scanning is on, such an upload returns `400`, and the error's `message` says that the files are too repetitive.

The offender is often a log or a data file, and the remedy is to remove or shorten it. The engineer excludes the debug output from the packaging step and uploads again.